**How to cover a behaviour change with tests in anthropic-sdk-python**

These steps follow the testing rules in the CLAUDE.md file of the anthropic-sdk-python repository, which holds the Anthropic SDK for Python.

1. **Write a test that fails first.** A behaviour change ships with a test that fails before the change and passes after it.

2. **Add the negative branch.** Covering it as well means that a wrong implementation fails.

3. **Repeat for every twin.** The twins are the sync and async clients, and the beta and stable modules. Each of them is covered.

4. **Extend the tests that exist.** If the change gives several methods the same support, take one existing test per method and extend it. A new file that re-tests everything is what the guide tells contributors not to add.

5. **Look for lists copied by hand from generated code.** The fields an accumulator folds, the union members a tuple tracks and the literals a map covers all count. Each such list requires a tripwire test, because otherwise a field or variant added later is dropped silently.

6. **Write the tripwire as a comparison.** Unlike the test from step 1, a tripwire asserts no behaviour. It checks the hand-written list against the generated type it was derived from, and it goes red when the spec changes one of them without the other.

7. **Make its failure actionable.** State which hand-written code needs updating, either in the assertion message or in a comment. The existing `test_tracks_tool_input_type_alias_is_up_to_date` does this.